Log noise once bothered the author of a Go daemon that summarizes sensor readings from greenhouses with Claude. The SDK printed a warning about credentials at startup, so the author switched to the silent variant of the configuration option. During the upgrade to the new major version, that variant turns out to be marked as deprecated.

The option is `option.WithConfigQuiet`. In the Go SDK v1 it suppressed a warning that the SDK logged. The Go SDK v2, which uses API version `2026-10-21`, no longer has that warning, so `option.WithConfigQuiet` does the same as `option.WithConfig` and is deprecated.

The fix is to replace `option.WithConfigQuiet` with `option.WithConfig`. In v2, `option.WithConfig` is one of the client's credential options, so it must be the only one passed to `anthropic.NewClient`. With a second, such as `option.WithAPIKey`, every request fails.